A data analyst counts tool calls from proxy logs that record only HTTP headers. Tools that ask the user a question midway seem to show up twice, with entries he can't tell apart.

He is seeing Multi Round-Trip Requests (MRTR) in the Model Context Protocol (MCP) Streamable HTTP transport, revision 2026-07-28. With MRTR, server-to-client interactions such as sampling, elicitation and roots are embedded in results as input requests, and the client retries the request. That retry carries the same `Mcp-Method` and `Mcp-Name` headers as the original. The only thing that marks it as a retry is in the body: `inputResponses` or `requestState`. To separate first attempts from retries, his counting has to happen somewhere that can read the request body and look for either of those two fields.